**Agent-based hooks in Claude Code**

An agent-based hook, declared with `type: "agent"`, is a Claude Code hook handler that resembles a prompt-based hook but adds multi-turn tool access. A prompt-based hook makes one LLM call. An agent hook spawns a subagent, which can read files, search code, and inspect the codebase to verify a condition before it answers. The feature is experimental, and its behavior and configuration may change in future releases. For production workflows, prefer command hooks, which run shell commands.